A product manager building a coaching app has a working prototype on one AI model and wonders whether teams ever switch before launch, and on what grounds. Section did, according to Anthropic's case study. Section, an AI workforce transformation company, initially prototyped ProfAI, its AI-powered coach, with GPT-4. It ultimately chose Claude, judging its performance as a strategic thought partner to be superior. COO Taylor Malmsheimer explained the deciding factors: "We've found that Claude's feedback and tone better aligns with what we need to create an engaging user experience." The reasons Section gave centered on the quality of feedback and the tone, and the judgment was Section's own.